**Q: My Claude-based prototype works and my manager wants a launch checklist by Friday. What should be on it besides "test it"?**

One reference answer in the evaluation set of the Claude Cookbook guide "Retrieval augmented generation" (published July 2, 2024) lists seven rollout practices that you can use as a starting checklist:

1. Retry logic for error handling
2. Thorough staging and testing
3. Load testing
4. Error handling and logging setup
5. A gradual rollout process
6. Documentation and training
7. Monitoring and alerting

Testing accounts for two of the seven items, since load testing is listed separately from staging and testing. The remaining five cover how failures are handled and logged, how the release is phased in, how people are prepared, and how the system is watched.